`"titles"` is a `display` value for Claude's thinking on the Claude API. In a stream, it puts one thinking title in each `thinking_delta` event that has text. It's the value to choose for telling users what Claude is working on during its reasoning when the model is Claude Opus 5.6 or Claude Sonnet 5.6. Summaries can't do that job on those two models, since each block's summary arrives after that block's reasoning ends. Titles are requested in place of summaries, so `"titles"` replaces `"summarized"` in the request.